**Can an audit script find allowed scan failures?**

An audit script cannot use Plugins API responses to list the plugin versions whose failed content scans were allowed in claude.ai, because nothing returned for a Claude Enterprise organization records that decision. An allowed failure can look the same as an ordinary scan warning. Comparing results before and after does not always help either, since allowing a version that already carries a warning produces no change in its scan data. The script should read every such result as ambiguous. The value that covers both cases is `warn`, in the `assessment` field of `content_scan`.